Redesigning a system while migrating it changes how the rules get stress-tested in Anthropic's Claude Code Migration Kit, which by default targets structure-preserving migrations (same architecture, same data structures, new language). For a redesign the bakeoff is invalid, so adversarial design-doc review takes its place, and Claude explains the reason to the human. To catch this case, the `code-migration` skill instructs Claude to look at the posture in §0 of the rulebook before starting the stress test.